User-level spend caps in Claude Enterprise set consumption limits for individual accounts. They are essential where usage varies significantly across roles. Before rollout, admins should define consumption tiers based on role type, such as light, standard, and power, which makes caps easier to assign and adjust consistently. Caps should start conservatively, because raising one at a user's request is easier than walking back an overage.